**What is the `configure` skill in the Discord plugin for?**

The Discord plugin in Anthropic's claude-plugins-official GitHub repository connects a Discord bot to Claude Code through an MCP server. Its `configure` skill is user-invocable, and you run it as `/discord:configure`. It does two jobs: it saves the Discord bot token, and it reviews the access policy, meaning the rules for who can reach you through the bot.

The skill's description names the moments it is meant for: a user pastes a Discord bot token, asks to configure Discord, asks "how do I set this up" or "who can reach me," or wants to check the status of the Discord channel.